**Marking a missing file as a failure**

If Claude requests an `insert` into `/memories/notes.txt` and the file is absent, the application cannot complete the operation and has to say so. It answers with a tool result whose text explains the problem and whose flag marks it as an error:

```json
{
  "type": "tool_result",
  "tool_use_id": "toolu_01C4D5E6F7G8H9I0J1K2L3M4",
  "content": "Error: The path /memories/notes.txt does not exist",
  "is_error": true
}
```

The message goes in `content`, and the flag is `is_error`. This is how the Claude API's memory tool returns errors, much as the text editor tool does.